Image-size recovery in Claude Code was improved in version 2.1.333 (November 30, 2026). It applies when the API refuses images because of their size and lists which ones it refused. In that case Claude Code removes just the listed images, and those images stay removed on later turns of the conversation.